The Scriptivox plugin, which transcribes audio and video for Claude using the user's own Scriptivox account, lists a set of tools for account and product information. Three concern the account, and three concern the product:

```
get_account
get_credits
get_billing_history
get_pricing
get_product_info
get_supported_languages
```

All six names appear in the tool list on its Claude marketplace page.